`installed_plugins.json could not be read and was rebuilt` is a note printed by `claude plugin list` in Claude Code. It concerns an `installed_plugins.json` that either isn't valid JSON or isn't a list of plugins, and a file in that state can't say which plugins were installed. The note includes the path of a kept file named `installed_plugins.unreadable.<date>.<hash>.kept`, and it keeps printing for as long as that file sits beside `installed_plugins.json`.